`scope` is a required parameter in an authorization request for signing in with Claude (beta). It holds one or more sign-in scopes, as in this example value:

```
openid email
```

An ID token is returned only if `openid` is among them. Like the other authorization request parameters, `scope` travels in the query string of a standard authorization request or in the body of a pushed authorization request.